# Questions and answers about Claude Compliance API coverage

The Claude Compliance API gives security and compliance platforms access to an organization's Claude activity.

**Does it cover Claude Code?**
For Claude Enterprise, yes. Session content from Claude Code is available for use via the CLI and via Claude Desktop.

**Which Cowork surfaces are included?**
Claude Enterprise organizations get Cowork session content via Claude, Claude Desktop and Claude Mobile.

**What is in a Cowork or Claude Code session record?**
It holds prompts and responses and the content of tool calls. Skills and artifacts content is included as well, captured as transcript text.

**Is work done in Excel or Outlook visible?**
For Claude Enterprise, session content from the Claude for Microsoft 365 add-ins (Excel, Word, PowerPoint and Outlook) is available in beta. Besides prompts and responses, it includes drafted emails, formulas and document text from those add-ins.

**Is Claude Science covered?**
Its session content, including prompts and responses, is also accessible to Claude Enterprise in beta.

**How does a Claude Platform customer get started?**
The customer contacts their Anthropic sales team. Enabling the API from Organization settings > API is the Claude Enterprise procedure.

**What kinds of vendors offer integrations?**
They span data loss prevention (DLP), secure access service edge (SASE), data security, SIEM (security information and event management) and security operations, identity, eDiscovery, AI security posture management, and AI observability and telemetry infrastructure.

**Can a vendor with its own integration take part?**
Any security, compliance or IT platform that has built a Compliance API integration can apply to join the program.